Ten to twenty items is the target when a student hands over study materials during setup of the law-student plugin from Anthropic's claude-for-legal repository. A student who shares fewer than 10, for example six outlines and two syllabi, falls below that range. In that case the `cold-start-interview` skill marks the profile it writes for the student with the flag `LIMITED DATA`.